**Running several Grafana datasource queries at once**

Several datasource queries can run in a single Grafana call as long as each entry in the `queries` array has a different `refId`. Entries also carry `datasource: {"uid": ...}`, `intervalMs`, `maxDataPoints` and fields specific to the datasource type. The time window is given by `from` and `to`, which accept relative values like `now-1h` or a millisecond epoch written as a string or an int. The endpoint is `POST /api/ds/query`, documented in the grafana-api skill reference of Anthropic's claude-tag-plugins repository.